**My `left_click` handler crashed while scaling because `input.coordinate` was undefined. Is that a malformed call?**

That call is valid. In the SDK computer toolset (beta), a click or scroll with no `coordinate` acts wherever the cursor already is, so there's nothing to convert. A TypeScript `left_click` sees the missing `input.coordinate` as null or undefined. Scale only when a point is present:

```typescript
protected override async left_click(
  ctx: BetaToolsetCallContext,
  input: BetaComputerLeftClickInput
): Promise<void> {
  const point = input.coordinate ? toDisplay(input.coordinate) : undefined;
  await this.display.click(point, input.text);
}
```

Here `toDisplay` is your own helper that turns screenshot pixels into display pixels, and `display` is your wrapper around the desktop. Pass `input.text` along too: it names a modifier to hold during the click, such as `"shift"`.